Lowering effort or moving to a cheaper model can shrink a Claude API invoice while also making the results less accurate. Spend is best judged per completed task, and a cheaper model that fails still bills its tokens and then the retry. For that reason such a change needs a measured quality cost and a deliberate yes from the project's owner before adoption. Changes of this kind are known as tradeoff levers, a group made up of budgets, effort, model choice and multi-model architectures.